A TypeScript developer wants agent replies to appear word by word and is unsure whether this needs a special header or a separate library. In Anthropic's Chat SDK × Claude Managed Agents quickstart (`managed-agents/chat-sdk` in `anthropics/claude-quickstarts`), the regular SDK covers it: `@anthropic-ai/sdk`, version 1.0 or later in this project.

The SDK sends `event_deltas`, the query param that requests text fragments while a message is being written. The quickstart opens its event stream with:

```ts
event_deltas: ["agent.message"]
```

The SDK also ships the `accumulateManagedAgentsEvent` helper. Both work under the standard `managed-agents-2026-04-01` beta header, which the SDK adds automatically. One condition applies: the quickstart's `skill.md` says the streaming feature itself is still enabled per organization while the 2026-07-01 update rolls out.